**Zoom Realtime Media Streams: an introduction**

Zoom RTMS, short for Realtime Media Streams, gives an application access to the live media of a Zoom meeting over WebSocket. The Zoom plugin, a partner-built Claude plugin kept at `partner-built/zoom-plugin` in Anthropic's `knowledge-work-plugins` GitHub repository, covers it in a use-case page titled "Real-Time Media Streams". That page names five kinds of live content (audio, video, transcripts, chat and screen share) and four purposes (real-time AI processing, transcription, analysis and recording). It stresses that this access works without meeting bots.

The plugin describes an RTMS session as five steps. First, a meeting starts with RTMS enabled. Second, the application receives a webhook event named `meeting.rtms_started`. Third, it connects to the Signaling WebSocket, and fourth, to the Media WebSocket. In the fifth step live audio, video, transcript, chat and share data arrive.

Three of the media types have a listed format and a typical use. Audio comes as PCM 16-bit and serves transcription and analysis. Video comes as H.264 and serves visual AI and recording. Transcripts come as JSON and serve real-time captions.

Because a session begins with a webhook event and continues over WebSocket, the use case draws on two of the plugin's skills. The zoom-rtms skill is the primary one and holds the comprehensive documentation. The webhooks skill covers receiving the RTMS start and stop events.